**No client code is needed to load a discovered definition**

After a tool search on Claude 4.5 or a later model, the response lists matches by name, which can look like a cue to paste in their schemas. The Claude API does that step itself, swapping each pointer for the complete definition before Claude sees it. The developer's part is to include every matching definition in the `tools` parameter, so a match on `get_weather` needs a `get_weather` definition there. The pointers are `tool_reference` objects, found in the result's `tool_references` array.